Zoho Invoice is a plugin listed in the Claude marketplace on claude.com, where it can be added to Claude. Its listing describes the Zoho Invoice MCP Server as a way for AI assistants to manage invoices, payments and billing data using natural language, meaning that a user states the task in ordinary words.